**Building an effort dropdown: which options, and which one preselected?**

*Our internal playground for the Claude API lets people pick a model and how hard it thinks. I want the initial selection to match what the API does when nothing is sent.*

List five options for `output_config.effort`, the setting that controls thinking depth: `low`, `medium`, `high`, `xhigh` and `max`.

The preselected value has to follow the model, because the default is not shared:

| Model | Default effort |
|---|---|
| Claude Opus 5.6 | `medium` |
| Claude Sonnet 5.6 | `medium` |
| Claude Opus 5.5 | `medium` |
| Claude Opus 5 | `high` |

When a user picks a level, pass it in the TypeScript `client.messages.create` call as, for example, `output_config: { effort: "xhigh" }`.